When estimating the bill for a retry after a Claude refusal, leave most line items at their usual price: the refused call, the retry's output, and any input the first model did not read from its cache. Only the cache-read portion gets cheaper, being charged at the read price on the second model instead of the write price. That limit defines fallback credit, a beta on the Messages API, and it is one reason the feature suits long cached conversations and system prompts.